**Q: New to this. Can I see when people start up Claude Code sessions in our org?**

You can, through the Compliance API. GET `/v1/compliance/activities` lists compliance activities for your tenant, and the type `ccr_session_created` records that a Claude Code session was created. A session here means one coding interaction with Claude.

Each event identifies the new session in `session_id`, a string such as "cse_01HX...", and includes an `actor` field. Request only this type with the filter below:

```
GET /v1/compliance/activities?activity_types[]=ccr_session_created
```

The results are paginated. A page can hold fewer than `limit` activities while `has_more` is still `true`, so keep paging until `has_more` is `false`.